**I administer Claude Desktop on 3P and I've searched the configuration for the toggle that enables the secure sign-in form and the CAPTCHA card. Which key is it?**

There isn't one. In Claude Desktop on third-party (3P), the secure sign-in form (where a user types a password or one-time code for a site) and the CAPTCHA card (which names a site asking whether the user is human) both arrive with the built-in browser, in version 20.3155.0 or later, and neither has a separate setting. One addition applies if Claude in Chrome, Anthropic's browser extension, is also on: Claude can then show the secure sign-in form for a site in the user's own browser, provided the user's extension is a version that supports the form.